**101 items or 1,025 bytes: rejected Claude Tag domain requests**

A list with 101 items is one too many for a Claude Tag domain entry (an allow or block entry in a Bundle), and a path pattern of 1,025 bytes is one byte too long. The lower bound is 1 in both cases, so zero items or a zero-byte pattern is also invalid. Each of these mistakes produces a `400` response without an error code from the Claude Tag API (beta, Claude Enterprise organizations only). The ranges to check are 1–100 items for each list in `match` and 1–1,024 bytes for each entry of `path_patterns`.